**Q: How do I export a diagnostic report from Claude Desktop on third-party (3P)? On one laptop the window is completely blank, so there's nothing to click.**

Work on the affected machine and use the menu: **Help → Troubleshooting → Generate Diagnostic Report**. Click **Export to file**, then choose where to save the `.zip` file.

A blank window doesn't block you. When Claude's window is empty, that same menu item opens the save dialog directly, and you only pick a location. The report holds the configuration state, application logs, and environment details. Review the files in the `.zip` before you send it to your Anthropic representative, because log lines can quote text from a file, a message, or a tool's output.